**I'm fairly new to Claude Managed Agents. If I put one of my custom tools on the auto permission policy, I assumed the server just approves everything so I never get interrupted. Have I got that right?**

No, auto does not mean blanket approval. Under the auto permission policy for custom tools in Claude Managed Agents, the server examines every tool call and reaches one of three results. A call it judges safe is allowed. A call it judges high-risk is denied. When it can't tell which of those applies, it asks you, the developer. You should therefore expect some calls to be refused and others to come to you for a decision. Auto mode for custom tools was announced in beta on December 9, 2026.